**Our eval only covers the support chat path. Can a green run also sign off on Claude API cost changes to our summarizer?**

A passing run says nothing about a path the eval never exercises, so it can't validate the summarizer changes. What you do next depends on the kind of change. A free win, meaning something like prompt caching or batch processing that lowers cost without lowering output quality, can go in, but you have measured it on cost only and should say so when reporting it. A tradeoff, meaning a change to budgets, effort, model choice or multi-model architecture, should remain a proposal that you don't apply. To unblock it, build a small eval for summarizer traffic, which can be about 20-30 frozen real requests.